**`~/.claude/projects/`: session storage**

`~/.claude/projects/<encoded-cwd>/*.jsonl` is where Claude Code stores sessions, including those created through the Claude Agent SDK in Python or TypeScript. The `<encoded-cwd>` part is a directory name derived from the absolute working directory. Setting the `CLAUDE_CONFIG_DIR` environment variable changes the location: session files are then kept under `$CLAUDE_CONFIG_DIR/projects/` instead of the default path.

```text
~/.claude/projects/<encoded-cwd>/*.jsonl
$CLAUDE_CONFIG_DIR/projects/
```